**Q: Pyvar Arch API Gateway says "Verified" on its listing. That means Anthropic checked who the developer is, correct?**

Yes. In the Claude marketplace on claude.com, the Pyvar Arch API Gateway plugin shows Verified as its developer tier. The listing explains the label in one sentence: "Verified plugins come from developers whose identity Anthropic has verified." The statement concerns the identity of the developer behind the plugin, and Anthropic is the party that verified it. On the plugin's page, the developer tier appears next to the categories Engineering, APIs and Code, and a "Learn more" prompt follows the explanation of the Verified tier.